Prompts carried over to Claude Opus 5 from another Claude model may include a closing request to double-check the result. Delete it. Claude Opus 5 already verifies its output well, and asking again can trigger over-verification, raising both token use and latency. Other current Claude models, including Claude Haiku 4.5 and the Claude 4.6 models, benefit from such a request, which reliably surfaces mistakes, particularly in math and coding. The technique is called a self-check, typically worded "Before you finish, verify your answer against [test criteria]."